**Anthropic's Support team and compromised API keys**

Anthropic's Support team is the contact for two situations involving a possibly compromised Claude API key. The first is suspicious API activity that continues after you have revoked the key. The second is any other concern that you have. Revoking the key is something you do yourself, immediately, with the "Delete API key" option on the Claude Console's API keys page at platform.claude.com/settings/keys.